**Q: We're about to connect a Slack workspace to Claude Tag. I heard it gets locked to whatever model is the default on the day you connect, so should we time it carefully?**

That describes the older behavior. The Claude Code 2.1.282 release notes (September 24, 2026) reported a change to Claude Tag, Claude's presence in Slack: newly connected Slack workspaces follow the current default model instead of keeping whichever model was the default when they were connected. A workspace you connect now tracks the default as it changes, so the connection date does not fix its model. The change was stated for newly connected workspaces, which is your situation.